Hundreds of identically named configurations have piled up in a parking app's account, and every dispute submitted by a driver takes a beat longer to start than it should. The cause sits in the request handler: it calls `agents.create()` before opening each session on Claude Managed Agents.

This is an anti-pattern, whether the call runs at the top of every script run, per request or per cron tick. It accumulates orphaned agent objects, pays create latency on every invocation, and defeats the versioning model, which expects one persisted agent updated in place.

The fix is to hoist `agents.create()` into one-time setup and persist the agent ID. The handler then only starts a session. With the Python SDK's beta namespace:

```python
def handle_dispute():
    return client.beta.sessions.create(
        agent=AGENT_ID,              # saved during setup
        environment_id=ENVIRONMENT_ID,
    )
```